The old CA fingerprint, kept in your records, identifies a certificate authority (CA) that a proxy on a Claude Enterprise MCP tunnel may still use. During a tunnel check, it joins the list of expected CAs when an install that has ever connected to this tunnel gives one of two results: it prints nothing, or it prints a fingerprint that an Owner doesn't find under **Certificates** on the tunnel's page.